# Decision guide: choosing a skill in Automations.app's WhatsApp Business Skills plugin

Automations.app's WhatsApp Business Skills plugin, found in the Claude marketplace, divides WhatsApp Business work among several named skills. The questions below sort a task among four of them, following the descriptions in the plugin's listing.

**Is the task about an ad and the chats that it produces?**
Choose `whatsapp-click-to-whatsapp-ads`. This skill both plans and audits Click-to-WhatsApp ads. Its scope includes the ad copy, the conversation starters, and attribution, which it traces from spend to qualified chats.

**Does the task involve appointments, qualifying leads or customer intake?**
Choose `whatsapp-flows-design`. It designs WhatsApp Flows for three listed purposes: appointments, lead qualification and structured customer intake.

**Is the task an ecommerce workflow?**
Choose `whatsapp-commerce-journeys`. It drafts WhatsApp Business ecommerce workflows for order updates, support and post-purchase follow-up, and the listing describes those workflows as consent-aware.

**Has something gone wrong with the messages themselves?**
Choose `whatsapp-deliverability-and-quality`. Diagnosis is its job, and it covers WhatsApp message failures, quality issues, status gaps, templates and sender-health changes.

**When two skills seem to fit**

Qualification shows up in two descriptions. In the ads skill it is the end point of attribution, where spend is connected to qualified chats. In the Flows skill it is one of the things that a Flow is designed to do, namely lead qualification. A question about what ad spend yielded belongs to the first, and a request to design the qualifying step belongs to the second.

The verbs in the listing also separate the four skills: the ads skill plans and audits, the Flows skill designs, the commerce skill drafts, and the deliverability skill diagnoses.